**Cowork folders reconnected after an automatic import**

Cowork can read and modify files in a person's folders after a move just as beforehand, because those folders are reconnected with no prompt. Project descriptions, project folders and session folders are all preserved, although anything copied by a version older than Claude Desktop v5.1231.0 does not regain them. This behavior arrived on 2026-11-10 for third-party (3P) deployments as a change to `claudeAiImport.automatic3pImport`.